**An MCP server ships a new tool overnight**

Your agent connects to an MCP server, and the server's owner adds a tool that writes data. Under the defaults of Claude Managed Agents (beta), the agent has that tool, because all exposed tools are enabled. Naming the tools you want and setting `default_config.enabled` to `false` prevents it, and unused servers should be removed altogether. For writing tools you do keep, ask whether a change is irreversible or whether tool-result text alone should be unable to trigger a call. If so, and the agent reads MCP results or repository files, use `always_ask` on that tool.